**The shape of a complete Zoom RTMS media configuration**

The Zoom plugin is a partner-built Claude plugin in Anthropic's knowledge-work-plugins repository on GitHub. Its RTMS skill includes a media types reference covering the meeting data that Zoom RTMS carries: audio, video, screen share, transcript and chat. The reference gathers the settings for all of them into one JavaScript object named `mediaParams`. That object has five keys, one for each media type: `audio`, `video`, `deskshare`, `transcript` and `chat`. Screen share has its own key, `deskshare`, and is not configured inside `video`.

Three of the five blocks begin with a `content_type` field:

```javascript
audio: {
  content_type: 1,  // RTP
  sample_rate: 1,   // 16kHz
  channel: 1,       // Mono
  codec: 1,         // L16 (PCM)
  data_opt: 1,      // Mixed stream
  send_rate: 20
},
transcript: {
  content_type: 5,  // TEXT
  src_language: 9,  // English
  enable_lid: false
},
chat: {
  content_type: 5   // TEXT
}
```

In the audio block, the value 1 appears five times and means something different each time: RTP as the content type, 16kHz as the sample rate, mono as the channel layout, L16 (PCM) as the codec and a mixed stream as the data option. The `send_rate` of 20 corresponds to the recommended 20ms interval.

Transcript and chat share content type 5, which stands for text. The transcript block adds two language fields. `src_language: 9` requests English, and `enable_lid: false` turns off Language Identification, so the transcript stays fixed to English rather than switching language automatically. The chat block in this example holds `content_type: 5` and no other field.